**Decision guide: does the ADLC plugin match your task?**

Three questions show whether ADLC, a plugin listed on claude.com in the Claude marketplace, fits a piece of work, judging by what its listing states.

**1. Does the work involve .agent files?**
Every activity that the listing attributes to ADLC applies to .agent files. No other file type appears in its description. If the task centers on files ending in `.agent`, continue to the next question.

**2. Is the work about Agentforce agents?**
Spelled out, ADLC is Agentforce Agent Development Life Cycle, so the name itself ties the plugin to developing agents for Agentforce.

**3. Is the task one of the six listed activities?**

| What you need to do with .agent files | Verb in the ADLC listing |
|---|---|
| Write them | author |
| Find them | discover |
| Set up their starting structure | scaffold |
| Roll them out | deploy |
| Check them | test |
| Improve them | optimize |

A task that passes all three questions falls within the plugin's stated scope. For example, someone who wants to scaffold a .agent file and later test and optimize it is asking for three of the six activities that the Agentforce Agent Development Life Cycle plugin lists. The marketplace entry for ADLC is at https://claude.com/marketplace/plugins/adlc.